**Choosing an idempotency key for our Claude Managed Agents webhook consumer. Is the session ID good enough?**

No. The session ID names the resource, and one session produces many events; `session.status_run_started`, for example, fires on every transition to `running`. Keying on the session would discard real events. Use the payload's top-level `id`, a value prefixed with `whe_`. It identifies the event and not the delivery attempt, so every retry of that event repeats it unchanged. In a Python Flask route, after `client.beta.webhooks.unwrap()` has verified the signature and returned `event`:

```python
if event.id in seen_event_ids:
    return "", 204
seen_event_ids.add(event.id)
```

Here `seen_event_ids` is your own record of events already handled. A retry finds its ID there, gets acknowledged, and does no work a second time.